Restoring a cluster from backup went almost perfectly for an amateur hockey league, except that the new pod connecting Claude to the fixtures server sits at `Init:0/1` and goes no further.

For a Claude Enterprise MCP tunnel installed with Helm, `Init:0/1` on a new pod is the cue to inspect the server certificate's Secret. Check whether the Secret is present, and whether any of its keys is missing.

If the Secret or one of its keys is missing, there are two remedies: run setup again, or create `tunnel-tls` again. This status differs from `Init:Error` and `Init:CrashLoopBackOff`, which call for reading the `check` container's log. Because the rollout hasn't finished and any old pods serve only until they restart, correct it immediately.